# How to approve your organization's managed settings in Claude Code

Server-managed settings, which Claude Code fetches from your organization, can include entries that need your approval in the security approval dialog. Two messages tell you that approval is missing.

## You declined the dialog

```text
Managed settings were not approved; exiting without applying them.
```

Claude Code exits after a decline and does not remember it.

1. If a listed setting is unclear to you, ask whoever maintains your organization's managed settings before you approve.
2. Start Claude Code again. The dialog comes back at the next start.
3. Approve it to continue under your organization's settings.

## The dialog could not be shown

```text
Your organization's managed settings need your approval, which couldn't be asked for here. Run `claude` in a terminal and approve them, then run this command again.
```

Here you were never asked. The command had no way to read from the keyboard, for instance because you piped or redirected its input, and it stopped before making any changes.

1. Note how the stopped command was launched: which user ran it, and whether `CLAUDE_CONFIG_DIR` was set.
2. Run `claude` in a terminal in that same way. Claude Code saves the approval and the approved settings in your configuration directory, so both runs have to use one directory.
3. Approve the settings if the dialog appears.
4. Rerun the command that stopped.